**Can I set the retention bucket once on my AWS account for all my EFS customers on Bedrock?**

No. When you serve Claude through Amazon Bedrock as an Enterprise Frontier Safeguards (EFS) platform, the S3 bucket and KMS key are saved per end customer, on that customer's own Bedrock project. EFS keeps retained prompts and responses in customer-controlled storage, and this command tells the project where that storage is:

```bash
aws bedrock put-project-data-retention-storage \
  --project-identifier "$PROJECT_ID" \
  --model-provider anthropic \
  --storage-destination customer_managed \
  --storage-configuration "kmsKeyArn=arn:aws:kms:us-east-1:111122223333:key/1234abcd-12ab-34cd-56ef-1234567890ab,s3BucketArn=arn:aws:s3:::amzn-s3-demo-bucket,s3BucketOwner=111122223333" \
  --region us-east-1
```

Substitute three values in the storage configuration: the key's ARN, the bucket's ARN, and the ID of whichever account owns the bucket. Run it for every project that you onboard.